**Letting a SessionStart hook see the agent type**

A SessionStart hook in Claude Code may need to know the agent type of a session that was launched with the `--agent` flag. Claude Code 2.1.2 (January 9, 2026) extended the hook's input with this information, filled in when `--agent` is specified. The field to read in the SessionStart input is `agent_type`.

```
agent_type
```